**While recovering from a `thread_` error on a resume, I received a newer response than the one I had. Ignore it and retry with my old token?**

No, use it. In the Claude API's Resumable Messages beta (header `resumption-2026-10-08`, paired on threads with `message-threads-2026-08-12`), a continue request can return an `error_code` that begins with `thread_`, which you handle with the thread error table. If you receive a newer response along the way, handle it as the next response of the same turn.

Then check whether that newer response paused. If it did, its resumption token is the one to send from then on, in place of the token you were holding.